# Design note: user input for a release assistant on the Claude Agent SDK

**Context.** We are building a chat-style release assistant on the Claude Agent SDK. Claude works on long tasks, delegates some of them to subagents through the Agent tool, and has to fit into the team's existing ticketing platform. This note records which SDK input mechanism serves each requirement.

**Chat during long runs: streaming input.** Streaming input lets the application send messages to the agent while it is working. Engineers want to type follow-up messages during a long-running operation, and they often know something Claude needs, such as which branch is frozen. Streaming input delivers that context without waiting for Claude to ask.

**Stop and redirect: streaming input.** The same mechanism backs the cancel button. It is the SDK's choice for interrupting the agent mid-task, whether the user sends a cancel signal or changes direction.

**Release sign-off: a custom tool.** Approvals already live in the ticketing platform. Custom tools, which are tools defined by the application, are the way to integrate external ticketing, workflow or approval systems.

**Pre-deploy checklist: a custom tool.** A deployment checklist is a domain-specific interaction, like a code review interface, and custom tools are meant for these too.

**Constraint on subagents.** `AskUserQuestion`, the tool Claude uses to pose multiple-choice clarifying questions, is not currently available in subagents spawned via the Agent tool. We therefore plan no flow in which one of those subagents questions the engineer through it. Clarifying questions from the main agent still reach the UI through the `canUseTool` callback.